The Claude Science desktop app was a separate application, apart from Claude, that ran on a user's own computer or on a Linux server. Despite the word "desktop" in its name, it also covered the version started on a Linux server with this command:

```
claude-science
```

The app has closed, and Claude Science is now part of Claude.